Business-pulse, a skill in Anthropic's small-business plugin that reads QuickBooks among other tools for its one-page snapshot, warns: "Do not trust a QuickBooks summary object." It tells Claude to take expenses, margin and accounts payable (AP) aging buckets from the report rows or from the detail call instead. For background the skill points to a shared file in the plugin, `shared/quickbooks-report-traps.md`, which it references by the relative path `../../shared/quickbooks-report-traps.md`.